**Diagnosing a failed Skill upload**

When creating a Skill with `POST /v1/skills` on the Claude API fails, the HTTP status narrows down the cause. A 503 can mean `cmek_context_unavailable`. A 400 can mean `storage_quota_exceeded`, `organization_on_hold`, `cmek_key_disabled`, `cmek_key_network_blocked` or `claude_code_key_creator_not_member`. The general HTTP errors shared by all methods are possible too. To see which endpoint-specific code applies, read the response body at `error.details.error_code`.